**Q: How does the TypeScript LSP plugin for Claude Code compare to what I get in my IDE?**

According to its listing in the Claude plugin marketplace on claude.com, the TypeScript LSP plugin's language server integration provides "the same code intelligence features you'd expect from a full IDE." That comparison is the listing's own claim. An IDE, or integrated development environment, is an editor bundled with development tools, and the code intelligence meant here is the analysis a language server performs on TypeScript and JavaScript source. The specific features the listing names for Claude Code are go-to-definition, find references and real-time error checking across an entire project.